Engineers at a water utility want every sluggish step of their planning assistant to run in the background: server-run tools, an MCP-connected asset register, tools called from Claude's code, and their own pipe-pressure simulation.

Async tools on the Claude Messages API cover only the last one. A custom tool that Claude calls directly can be answered with `status: "running"` and completed later. Calls of server tools, of the MCP connector and of programmatic tool calling can't be async, though those features can be in the same request. To keep the simulation a direct call, set its `allowed_callers` to `["direct"]` or omit the field.

Thinking blocks in earlier responses are supported; check the async rules before adding or editing the wait tool entry mid-conversation, or before editing or dropping an earlier call or result. The `thread` field is supported with limits.